**The response opens with a tool call and shows no reasoning**

An extraction pipeline on the Claude API requires Claude to call one particular tool on every request, and its logs show the call at the very start of each response with no thinking block. The forced call explains this: it comes first in the response. The setting responsible is `tool_choice`, when its value is a named tool or `any`. Changing it to `auto`, and describing in the prompt when the tool should be called, is the fix.